**Q: Several services post to our OTLP gateway. What do I grep the access log for to isolate Claude API span exports?**

Search the user agent field for `Claude-Platform`. Each request that the Claude API makes to an OpenTelemetry destination, which is the endpoint you registered to receive spans, includes this header:

```
User-Agent: Claude-Platform
```

The header labels the HTTP delivery request. Finding the spans themselves inside your observability platform takes a different filter: `service.name` = `claude-platform`. Note the casing, since the header value is capitalized and the service name is lowercase. The user agent helps you sort log lines, while the credentials for your endpoint belong in the request headers that you configure on the destination.